A nail technician named Priya has just rented her first studio and keeps client names in a paper notebook. She wonders whether a chat plugin could be the place where those records live. With Beauty Salon CRM by MakeBox, the answer is no: the listing for this Claude plugin says plainly that "The plugin is not a CRM by itself." A CRM is the system that stores contacts and appointments, and the plugin needs one connected through MakeBox. Two choices are named: MakeBox CRM, or the user's own GoHighLevel. Priya has no GoHighLevel, so MakeBox CRM is the option that does not require her to bring one. Once a CRM is connected, the plugin can show her day, find free times and book or move visits.